**Scheduled tasks** is an organization-wide setting in Claude Enterprise. When an owner turns it off, new cloud scheduled task runs stop for every member. In claude.ai, go to **Organization settings**, open the **Capabilities settings** page, and look in the **Remote sessions** section. One exception remains: scheduled tasks that belong to Claude in Slack can keep running. The setting is useful alongside the IP allowlist (beta), which doesn't stop the scheduled tasks of blocked users.